**Q: Can a Claude scheduled task log in to a site while I'm asleep? And how would I shut that off?**

Yes, if the task uses the cloud browser and the saved login is set to "Always allow." The first time the task needs that login, Claude asks you to approve it for that task, which you can do on the web, in Claude for Mac, or in Claude for iOS. Later runs usually skip the question.

After approval, Claude can sign in and act as you on that site while you're away. To stop it, switch the login to "Ask every time," remove the login, or delete the task. Saved logins are in beta, rolling out gradually on US Pro, Max, and Ultra plans.